**Symptom index: errors and warnings around Claude's client-side refusal fallback (beta)**

The middleware in the Python, TypeScript, C#, Go, Java, PHP, and Ruby SDKs retries refused messages on a list of fallback models. These four symptoms come from how a conversation is carried between requests.

**`thread_fingerprint_mismatch` on a retry.** The request continued a message thread. A thread is tied to one model, yet the middleware swaps `model` and leaves `thread` in place. Drop `thread` from your requests. If you never set it, look at the tool runner, which uses a thread by default and needs it turned off.

**One warning in the logs, and every turn goes to the original model first.** No `BetaFallbackState` was passed. That object records which entry took over, and without it each request starts at the model you requested. Go shows the same behavior but logs no warning.

**The position is lost after a restart, or restoring it raises an error.** The state exists only in memory. Save its index and set it on a new state: `index` in Python, TypeScript, PHP, and Ruby, `Index` in C#, `Index()` and `SetIndex()` in Go, and `index()` in Java. An error on reuse can mean the fallback list was shortened, since the index is a position in that list.

**Stored history works from one client and not from another.** Responses contain `fallback` blocks that mark handovers. The middleware strips them before sending, which is why responses can be stored unchanged. A client without the middleware forwards them as they are, and the API then needs a `server-side-fallback` beta.